`mcp_oauth_validate` is a beta method on `client.beta().vaults().credentials()` in the Anthropic Rust SDK. It validates an MCP OAuth credential held in a Managed Agents vault. The method takes `CredentialMcpOAuthValidateParams` and calls `POST /v1/vaults/{vault_id}/credentials/{credential_id}/mcp_oauth_validate`. Awaiting it returns `BetaManagedAgentsCredentialValidation`, a type of its own rather than the `BetaManagedAgentsCredential` that `retrieve` returns.

```rust
// params: CredentialMcpOAuthValidateParams
client.beta().vaults().credentials().mcp_oauth_validate(params).await
// awaited type: BetaManagedAgentsCredentialValidation
```